**No sign-up button for running Managed Agents on our own infrastructure?**

*Question:* My manager wants Claude Managed Agents running on servers we operate. I assumed I'd find a toggle or a download link somewhere and enable it myself, but I've come up empty. What am I missing?

*Answer:* Access to self-hosted Claude Managed Agents is something you request, and the request goes to your Anthropic account team. It's possible that someone at your company has done this already. If you belong to a Claude Console organization that has access, sign in at https://platform.claude.com and switch to that organization. While you sort out access, think about where the deployment will live: self-hosted Claude Managed Agents is deployed either on Kubernetes or on Docker Compose.